Reviewing, verifying and deciding remain a lawyer's job, while the software handles reading documents, applying the playbook, spotting issues and drafting the memo. For that reason, whatever the tool produces is treated as a draft awaiting attorney review, one that is cited, flagged and gated, and never as a legal conclusion. This division of responsibility is set out in the README of the `privacy-legal` plugin in anthropics/claude-for-legal.